`sudo rm -r /path/to/mcp-tunnel/data` deletes the stored credentials of a Docker Compose install when you remove a Claude Enterprise MCP tunnel. Replace the placeholder with the real location of that install's `data/` directory. Giving the full path protects other directories that have the same name.

```bash
sudo rm -r /path/to/mcp-tunnel/data
```